Idle and startup timeouts in a Claude Code self-hosted environment (public beta, Team and Enterprise plans) depend on activity signals that the session's Claude Code child process sends to the runner. In the other direction, the runner delivers rotated tokens and session-end signals. The activity signals travel over a pipe on file descriptor 3, and the control messages arrive on the child's stdin. Wrapper scripts may redirect the child's stdout but have to leave descriptor 3 open and unused. Finishing the wrapper this way preserves both paths with no further steps:

```bash
exec "$CLAUDE_RUNNER_CLAUDE_BIN" "$@"
```